Eighteen months into a postdoc, Mei-Ling's main experiment has stalled. She is unsure whether to push on, change approach, or pitch her advisor a different idea altogether.

Her situation matches what the Scientific Problem Selection skill is meant for. The skill comes from the Life Sciences Marketplace for Claude Code (anthropics/life-sciences) and helps researchers with project ideation, risk assessment, troubleshooting stuck projects and strategic scientific planning. Its README lists four use cases:

- Pitch and refine new research ideas
- Evaluate project risks and feasibility
- Navigate decision trees in active projects
- Strategic research planning and problem choice

For Mei-Ling, the third covers the choice of what to do with the stalled experiment, while the first two cover shaping a replacement idea and judging whether it is feasible. She installs it in Claude Code:

```bash
/plugin marketplace add anthropics/life-sciences
/plugin install scientific-problem-selection@life-sciences
```